The finance lead at a market-research startup is checking whether server-side summarizing of long agent sessions lowered the Claude API bill. The developer's spreadsheet compares request sizes before and after each summary and treats the summary itself as free.

That overstates the saving. Compaction, the Claude API's server-side summarize-and-continue edit, makes a summarization call, and that call is billed like any other request. It appears under `usage.iterations`.

The developer should read `usage.iterations` when logging spend and include the summarization call in each session's total, then compare cost per completed report with and without compaction. Session length matters to the result: in runs Anthropic measured for the platform docs, compaction took roughly a third off a long run's bill and saved nothing on a short run.